Handling Claude's tool calls by hand in the Messages API means noticing a `tool_use` stop reason, running each requested tool, putting the output into the right format, and keeping the message history up to date. A developer who wants that execution, formatting, and conversation management done automatically should use the tool runner, which is the advised option for most tool use on the Claude API.